Only one job at a board-game publisher, the rulebook proofreader, is meant to call the Claude API. A colleague notices that the image resizer, registered in the same SPIRE deployment, also fits the access rule.

The cause is the federation rule, which in Workload Identity Federation maps incoming identity tokens to an Anthropic service account. A `subject_prefix` like `spiffe://prod.example.com/*` matches every workload in that SPIFFE trust domain. The rule's `match` block should be locked to the narrowest scope that fits, and pinning it to a single workload means giving the full SPIFFE ID without a trailing `*`:

```json
{
  "match": {
    "subject_prefix": "spiffe://prod.example.com/ns/publishing/sa/proofreader",
    "audience": "https://api.anthropic.com"
  }
}
```

`subject_prefix` treats the SPIFFE ID as opaque text and accepts either an exact value or a trailing-`*` prefix. The `audience` matcher stays in place too, so tokens issued for other relying parties are rejected.